**`Account` in a telemetry destination action name**

`Account` appears in seven of the nine telemetry destination IAM actions on Claude Platform on AWS, and those seven are account-scoped:

```text
CreateAccountTelemetryDestination
GetAccountTelemetryDestination
ListAccountTelemetryDestinations
UpdateAccountTelemetryDestination
DeleteAccountTelemetryDestination
TestAccountTelemetryDestination
ListAccountTelemetryDestinationWorkspaces
```

A workspace ARN on any of them has no effect, so statements for them use `Resource: "*"`. The other two actions, `AddTelemetryDestinationWorkspace` and `RemoveTelemetryDestinationWorkspace`, apply to the workspace named in the route.